**I've confirmed that my Claude Code plugin command returns the right data from its MCP server. That's enough testing, isn't it?**

That covers one of three kinds of scenario. The tool-usage guide in the mcp-integration skill of Anthropic's plugin-dev toolkit lists these for commands that use MCP (Model Context Protocol) tools:

- **Successful calls:** create test data in the external service, run the command that queries it, and verify that correct results are returned.
- **Error cases:** test with missing authentication, invalid parameters and non-existent resources, and verify graceful error handling.
- **Edge cases:** test with empty results, maximum results, special characters and concurrent access.

A command checked only for correct results still has the error cases and edge cases left to run.